# Worked example: letting a member export her own Claude chats

Dana belongs to her company's Claude Team organization and wants a copy of her chats to look back over a project. She asks Marco, an Owner of the organization.

Marco can't run the organization-wide export, since that belongs to the Primary Owner, and Dana's request doesn't call for it. Owners and Primary Owners can both let members export their own chats. Marco goes to Organization settings > Data and privacy and, in the "Data management" section, turns on "Allow members to export their own data."

Dana first looks for the export in Claude for Android and finds nothing. Member exports are unavailable there and in Claude for iOS. On her laptop she opens Claude Desktop, goes to Settings > Privacy, and starts the export. Claude on the web would have served equally well.

The export contains Dana's own chats. Her teammates' chats aren't in it, because each personal export is confined to the user who requested it. She had uploaded a spreadsheet to one conversation, and its contents are missing, since personal exports omit the contents of uploaded files.

Dana's friend Lee has an individual Pro subscription and asks whether the organization export applies to him. It doesn't. People on Free, Pro, Max, or Ultra plans use the individual process described in "Export your Claude data" at `https://support.claude.com/en/articles/9450526`.